**I'm about to import from claude.ai, and I already have a project with the same name in Claude Desktop. When do I get to say what happens to it?**

You decide after the import finishes. The import wizard in Claude Desktop on third-party (3P) has a **Duplicates** step at that point, which lists imported projects whose names match projects you already have. Each duplicate gets two buttons, **Merge into existing** and **Keep separate**. The choice is made for each duplicate, so you can merge one project into its existing namesake and leave another standing on its own.